Before a quarterly review, an executive assistant has four loose ends. She needs to identify who in the company knows the most about supplier contracts, read one particular proposal, dig up an email thread about it, and confirm the details of a follow-up meeting.

Each errand matches something that Glean's listing in the Claude marketplace says the connector can do. It can find employees by name, role or expertise, so she can look for the contracts specialist by subject without knowing a name. It can read specific documents, which covers the proposal. It can access both Gmail and Outlook emails, and it can look up meeting details. The listed tools include `employee_search`, `read_document`, `gmail_search`, `outlook_search` and `meeting_lookup`. Claude gets these abilities through Glean's Remote MCP server once the connector has been added from the marketplace.